**Q: I assume the Prior Authorization Review skill just denies a request when the provider submits a bad procedure code. Is that right?**

A: No. In the Intake & Assessment subskill of the Prior Authorization Review skill (anthropics/healthcare repository), an invalid CPT/HCPCS code leads to PENDING status with a request for code clarification, under the decision policy in the skill's rubric.md file. A code counts as invalid when it is not found in the CMS Fee Schedule, is deprecated, or has an invalid format.

Claude offers the user three options:

1. Provide a corrected code and retry validation.
2. Continue, with the recommendation set to PENDING per the rubric.
3. Abort the review.

If the user continues, or if code validation fails, the invalid code status must be stored.